**Coming from sessions without async tools, I got "wait for a human" for free from a `request_signoff` tool. What replaces that pattern?**

A gate on the action itself replaces it. Without async tools, a Claude Managed Agents agent does nothing else until its tool calls have results. Once a session is created with async tools, a pending decision holds only that one call. The agent carries on with other work, and a custom tool like `request_signoff` that asks a person doesn't stop it. It can even reach the same goal by another route before anyone replies.

If the risky step is publishing a release, either set `always_ask` on the tool that publishes, or have your own publishing code check for the approval before it acts. If all work must stop while a person decides, leave async tools off.